**A reminder fires on the same step the user types, on Claude Sonnet 5.5**

Suppose a harness decides to send a status reminder just as the user adds an instruction. To avoid Claude Sonnet 5.5 misreading the instruction as prompt injection, the two must stay apart and never share a block. The user's words come first, as a text block following the `tool_result` blocks in the user message. The reminder, like any harness notice, comes after them in its own mid-conversation system message.